Onboarding is a common moment to register an end customer for Claude API attribution, because the customer's user profile has to exist before the first request that uses its ID. Do it one time and save the ID that comes back. Code that repeats the create call, for example at each login, makes an additional user profile every time, and supplying a matching `reference_id` (your own ID for the customer) doesn't prevent that. The cause is that `POST /v1/user_profiles` isn't idempotent.